The Migration Checklist in the hook-development skill's guide "Migrating from Basic to Advanced Hooks" (plugin-dev toolkit, anthropics/claude-plugins-official) gives seven steps for turning a Claude Code command hook, which runs a script, into a prompt-based hook, where an LLM reasons over written criteria:

1. Identify the validation logic in the command hook.
2. Convert hard-coded patterns to natural language criteria.
3. Test with edge cases the old hook missed.
4. Verify the LLM understands the intent.
5. Set an appropriate timeout.
6. Document the new hook in the README.
7. Remove or archive old script files.